# Design note: which MCP approval settings make scheduled runs wait

Scheduled tasks in the Claude tab of Claude Desktop on 3P can stall on a prompt or act without one, depending on four behaviors.

**A user's Always ask.** In 20.12914.0 or later, where Auto mode is available, users can set a tool with no policy entry to **Always ask** on the server's page. Claude asks before each call, even in Auto mode (where a safety classifier reviews calls) and bypass permissions mode (**Skip all approvals**). A scheduled run that calls the tool waits, unless the user has allowed the tool for that task.

**An administrator's `"ask"`.** This value goes in the `toolPolicy` of a `managedMcpServers` entry, on one tool or on `"*"` for the whole server. Set before devices update, it restores prompts for the read-only tools that recognized servers otherwise run unprompted from 20.3155.0, and it holds in Auto mode. Unlike **Always ask**, it can't be approved for later runs, so every run that calls the tool waits for the user.

**`mcpPersistentAlwaysAllowEnabled` set to `false`.** Claude asks before those read-only tools on every server, except in Auto mode and bypass permissions mode, and it asks before built-in web searches. Standing approvals for other tools stop applying in the Claude tab. Scheduled tasks lose them as well, unless `mcpScheduledTaskApprovalLifetimeDays` is `1` or more.

**Slack drafts.** From 20.12914.0, Claude saves a draft in the user's own Slack unprompted, in scheduled runs too, if Slack's own server has no policy entry for `slack_send_message_draft`. Sending is approved like any other tool. Setting the draft tool to `"ask"` requires approval in every mode and in scheduled runs. Setting `mcpWriteToolsAlwaysAllowEnabled` to `false` falls short, because it adds no prompt in Auto mode.